**I'm drafting my first efficacy assessment and want a checklist. What does Anthropic's clinical-trial-protocol skill say a description of the primary endpoint measurement should include?**

According to the clinical-trial-protocol skill in the anthropics/healthcare repository, it names the endpoint and describes the measurement procedure in detail. It identifies the instrument or scale by name, range and clinically meaningful difference; a validated scale also needs a validation reference and a description of its domains, while a clinical measurement needs a detailed procedure. Timing refers to the Schedule of Activities. The description says who performs the assessment: a trained investigator, blinded assessor, central reader or the participant by self-report. Standardization covers training requirements, quality control procedures and, for devices, calibration. Data collection covers source documents and eCRF entry.